**Q: I'm new to running our team's social calendar, and half my post ideas get lost before I write them up. Can Claude help me keep things organized in Ordinal, or see how a draft has changed?**

It can do both through the Ordinal connector in the Claude marketplace. Working inside your Ordinal workspace, Claude can capture ideas, search your content calendar, organize posts with labels and review a post's version history. The connector has two tools named for ideas, `ordinal_create_idea` and `ordinal_manage_idea`, and one named for labels, `ordinal_manage_labels`. Two more refer to post versions: `ordinal_list_post_versions` and `ordinal_get_post_version_content`.